A mod author who wants a picture and its surrounding layout to act as a single control in the terminal can place `Image` and `Box` elements inside a `Button`. Claude Code calls these picture cards, and they arrived in release 2.1.337. That version brought four more additions for mods: scrolling for a pane through `overflowY="scroll"`, unbound chords in `ui.key`, a spinner while a `Progress` is running, and file paths that can be clicked in Markdown the mod displays.